**Final step for a persistent `schema_enforcement_failed`**

`schema_enforcement_failed`, returned by models later than Claude 5.5 when Claude API structured output misses its schema, can recur even when the prompt and schema ask for the same keys and values. At that point, log the request or pass it to a person rather than dropping it. Further resends might not fix it. The input may have no value for something the schema requires, or it may be a case that the schema can't express.